The Flipsnack connector for Claude handles deletion by moving a flipbook collection to the Flipsnack trash. A collection that has been moved there can be restored. Deleting a collection is still marked as destructive, so Claude asks the user before running it. The connector works with the collections in an account on Flipsnack, a platform for digital flipbooks.